The CLAUDE.md file of the Chief of Staff agent, an example among the Claude Agent SDK recipes in Anthropic's claude-cookbooks repository, organizes the agent's business context under twelve headings. In order, they are company overview, financial snapshot, team structure, key metrics, current priorities, compensation benchmarks, board composition, competitive landscape, recent decisions, upcoming decisions, risk factors and available scripts. What appears under the business headings is sample data about TechStart Inc, a made-up company.